**Q: One of our customers just closed their account. Can I remove the user profile we made for them in the Claude API?**

Yes. The Claude API has a Delete User Profile endpoint for this, listed in the beta section of the API reference. A customer closing their account is the example use case given for it. Send an HTTP `DELETE` request with the profile's ID in the path:

```
DELETE /v1/user_profiles/{user_profile_id}
```

Order matters here. Your application should first stop sending that profile's ID, and only then issue the delete. Put the customer's profile ID, which looks like `uprof_...`, in place of `{user_profile_id}`.